**`human_review` in a bucket detach request**

`inference_data_privacy.human_review`, set to type `enabled`, turns Anthropic Human Review back on for a workspace. It belongs in an Admin API request that detaches a customer-owned Amazon S3 bucket from Enterprise Frontier Safeguards (EFS, beta), because Anthropic might refuse a detach that leaves the review off. In the Python SDK:

```python
client = anthropic.Anthropic()

workspace = client.beta.organization.workspaces.update(
    "wrkspc_01JwQvzr7rXLA5AGx3HKfFUJ",
    inference_data_privacy={
        "safeguards_storage": {"type": "internal"},
        "human_review": {"type": "enabled"},
    },
    betas=["efs-2026-10-01"],
)
```